`state.sync(...)` is the only route through which the coding agent may create cloud resources in the "Ship Your First Managed Agent" workshop on Claude Managed Agents. AGENTS.md pairs it with two helpers that go into each resource's arguments:

```python
name=state.name(...)
metadata=state.owner()
```

`state.name(...)` must appear in every `name=` and `state.owner()` in every `metadata=`. The stated reason is that a whole room may share one API key, and this convention is what keeps people's resources apart.